**Q: Reviewing a teammate's Claude API latency work. Some edits were timed, some weren't. How should these be organized and marked?**

Ask for one diff per change, so that each change's effect can be told apart and each can be reverted alone. Every diff then carries one of three labels:

- **Measured:** timed, and checked on the eval.
- **Proposed:** an edit that hasn't been measured yet.
- **Quality not checked:** timed at most, with no eval result.

Watch the edits that were timed but never run through the eval. They are "quality not checked", not "measured", since a timing says nothing about whether the answers held up. None of the diffs counts as a win until quality held and the wait fell on your workload.